**Where a computer records a Claude Desktop policy gap**

An administrator who wants to know which session types lost a policy limit, which limits are gone, and how to repair the problem can find all of that on the affected computer. Claude Desktop 5.1231.0 or later puts those details in one warning after it finds that the Claude Code managed settings in effect lack a limit from the organization's policy. Two places hold the warning: the diagnostic report, and the file `main.log` in the logs directory.